**Silent model substitution**

Silent model substitution is the serving of an eval request by a model other than the one requested, with nothing flagging the change. A score produced that way measures nothing, and the swap may not surface anywhere else. Evals built on the Claude API guard against it by asserting the response's `model` field on each call. There is also a second check: where the provider exposes usage or billing records, cross-check the eval's aggregate against them once.